Someone who wants Claude to search BioRender's templates and their own BioRender files can set this up personally, starting in the connectors directory. After opening the BioRender entry there and connecting it to Claude, the person completes authentication by following the instructions and signing in to an active BioRender account. Unless the workplace requires an admin to enable BioRender first, that completes individual setup of the BioRender connector.